**Checklist time: what has to be true of our Claude organization itself before anyone opens Google Cloud KMS?**

Confirm three organization-level conditions in Claude before starting on a customer-managed encryption key (CMEK), meaning a key that you hold in Google Cloud KMS:

- CMEK is turned on for your organization.
- The Compliance API is on.
- Anthropic has approved your organization for Access Transparency.

The third item is Anthropic's approval, so your admins can't satisfy it by themselves. If you're on Claude Enterprise, add one more line to the checklist: the admin should know which features turn off or change under CMEK before going ahead.